**Q: While debugging Claude's compaction beta in C#, I was going to dump the compaction block's content to our app logs. Any reason not to?**

Yes: the `Content` of a `BetaCompactionBlock` can hold secrets. In the Anthropic C# SDK, that is the block you get from `TryPickCompaction` on a beta response when using compaction (`compact-2026-01-12`). Keep its content out of logs, and don't display it either.

You can still record whether compaction succeeded, because `Content` is null on failure. Given a `BetaContentBlock` named `block`, this writes only a boolean:

```csharp
if (block.TryPickCompaction(out BetaCompactionBlock? compaction))
{
    Console.WriteLine($"compacted: {compaction.Content is not null}");
}
```